A frontend that needs a JWT for a Zoom Cobrowse SDK session should fetch it from a server endpoint such as `/api/token` instead of signing one itself. Signing in the browser would expose a credential that developers, by the account of the zoom-cobrowse-sdk skill in the partner-built Zoom plugin (anthropics/knowledge-work-plugins), often embed in frontend code by accident. The SDK Key can safely appear client-side, since the CDN URL already carries it. The credential that the skill marks as critical to keep on the server is the SDK Secret.

```javascript
const response = await fetch('/api/token', {
  method: 'POST',
  body: JSON.stringify({ role: 1, userId, userName })
});
const { token } = await response.json();
```